**The `--header` option of `claude mcp add`**

`--header` supplies a header when you add a remote HTTP server for the Model Context Protocol (MCP) to Claude Code. One use is passing a Bearer token in an `Authorization` header:

```bash
claude mcp add --transport http secure-api https://api.example.com/mcp \
  --header "Authorization: Bearer your-token"
```

Here `secure-api` is the server name, and `your-token` stands in for the real token.